**How to start a swap curve analysis with the LSEG plugin's `/analyze-swap-curve`**

This guide covers the first half of the `/analyze-swap-curve` workflow in the LSEG Financial Analytics Plugin, a partner-built plugin in the anthropics/financial-services GitHub repository. The command's argument hint shows what to type after its name:

```
argument-hint: "<currency e.g. EUR> [index e.g. ESTR]"
```

1. **Supply the inputs.** A currency is required, and examples include EUR, USD, GBP, CHF and JPY. You may add a reference rate index such as ESTR, SOFR, SONIA or TONA. A valuation date is also optional, and it defaults to today when you leave it out.

2. **Let Claude discover the swap templates.** The command tells Claude to call the LSEG swap pricing tool `ir_swap` in list mode, passing your currency and the index if you gave one. From the response, Claude extracts the available template references, the index details and the conventions.

3. **Let Claude build the curve.** The same tool is then called in price mode for six standard tenors, or swap maturities: 2Y, 5Y, 7Y, 10Y, 20Y and 30Y. At each tenor Claude extracts the par swap rate and the DV01, which measures the change in value for a one-basis-point move in rates.

These are the gather input, discover swap templates and build the swap curve steps. Three more complete the six-step workflow, in this order: overlay the government curve, decompose real rates, and synthesize curve strategy views.